**In my Claude browser use agent, whose job is it to resize zoom captures, mine or the API's?**

Yours. The Claude API downscales most oversized images, but it makes an exception for screenshots and zoom images that you return in `tool_result` content to the browser use and computer use toolsets. When one of those exceeds the model's limits, the API answers with a validation error.

Two limits matter, and breaking either is enough: the long edge and the number of visual tokens (28×28-pixel patches). Claude 4.7 and later models allow 2,576 px and 4,784 tokens, while all other models allow 1,568 px and 1,568 tokens. Add a resize step in your application between capturing the image and building the `tool_result`.